An accountant reviewing a target company notices that two years of tax filings are absent from the data room. She cannot finish her review without them and needs to ask the other party to supply them.

Intralinks DealCentre AI, an MCP server listed on the Claude marketplace that connects Claude to a user's DealCentre AI deals, supports creating document requests, which the listing abbreviates as DRLs. Their stated purpose is to chase down missing materials from counterparties, meaning the other parties to the deal. The server's tool list includes `create_document_request`. Because the same server can also browse and search the data room's folder structure, the accountant can look for the filings through Claude first and then have a request created for whatever she still lacks.